An engineer's database-migration agent uses Claude Mythos Preview on the Claude API and is told how many tokens each migration plan may consume. His manager asks whether the same model and allowance could move to one of the cloud platforms.

The allowance is a task budget: an advisory token count for a full agentic loop, in beta on the Messages API, set in `output_config.task_budget` with the header `task-budgets-2026-03-13`. Claude Mythos Preview is listed as supporting task budgets only on the Claude API. It is absent from the task budget lists for Claude Platform on AWS, Claude Models on Google Cloud and Microsoft Foundry.

He can stay on the Claude API or change models. Claude Mythos 5.2, Claude Mythos 5.1 and Claude Mythos 5 support task budgets on both Google Cloud options and on Microsoft Foundry (hosted on Anthropic). Claude Platform on AWS and Azure-hosted Foundry list no Mythos model for the feature.